**Collecting branch, staged and modified counts for a Claude Code status line**

Once its cache file is missing or has expired, a caching status line script for Claude Code gathers git state afresh. To confirm that it is inside a git repository, it calls `git rev-parse --git-dir`. The current branch name comes from `git branch --show-current`. The number of staged files is the line count of `git diff --cached --numstat`, and the number of modified files is the line count of `git diff --numstat`. The Bash, Python and Node.js versions of the script all use these same commands.